`inference.gateway.streaming` and `web_tools` are the settings to adjust when self-hosted Claude Managed Agents, upgraded from 0.16.0 or earlier, calls models through an `anthropic-messages` model gateway. Set `inference.gateway.streaming` to `false` if the gateway rejects streaming. Delete every `web_tools` setting if it rejects web tools. The deletion has consequences: the server refuses agents that name a web tool and leave it on, and other agents lose the tools with no error.